**File transfer is running, yet attachments are still off**

Marta administers a university compute server. File transfer to it works from ordinary tools, but she once arranged it so that transfers see a different directory layout from an interactive login. A researcher's Claude Desktop now says previews and attachments are off, with the words "let SFTP reach your home folder".

The researcher is in an SSH remote session, in which Claude Desktop runs a remote server and the Claude Code engine on the host. That phrase in the notice means that turning SFTP on isn't the repair. Marta needs to set up the SSH server so that SFTP sees the home directory at the same path as the login shell does. After she makes the change, the researcher quits Claude Desktop, reopens it, and starts a new session.